**Q: My Python Agent SDK app shows the files an external MCP server hands back. I've been pulling them out of the tool result text with a regex. That's the only way, right?**

It isn't, and you should stop parsing that text. Claude receives each MCP `resource_link` block as a line of text in the tool result, which is what your regex matches. To render the files, read the `resourceLinks` key of `UserMessage.tool_use_result`, which holds the links as a list of dicts:

```python
if isinstance(message, UserMessage) and message.tool_use_result:
    for link in message.tool_use_result.get("resourceLinks", []):
        print(link)
```

This requires Python Agent SDK 0.2.150 or later and Claude Code v2.1.257 or later. The key is absent on subagent results and for in-process `tool()` tools, and it holds at most 50 links per result.